A staircase walk searches a grid of Claude model tiers (rows) and effort levels (columns) for the cheapest cell that still clears an eval's quality floor. It enters at the highest cost-plausible new-generation tier at low effort. A pass sends it down one tier, a fail sends it right to higher effort, and cells are pruned by the cost of the incumbent, the current passing cell. Two cells lie outside the grid: the frontier tier's low-effort cell is the on-fail extension above it, and the old model at low effort is the round-0 diagnostic below it.